**Q: What's the slash command in Claude Code for seeing what's new? I remember `/release-notes`, but a coworker says it's gone.**

Your coworker is half right. Claude Code 2.1.345 (December 10, 2026) changed `/release-notes` to `/changelog`, but the old name was kept and still works, so typing `/release-notes` out of habit is fine. The current name is:

```
/changelog
```

According to that release's notes, `/changelog` shows what's new since your last update, and you can search it, which helps when you want to find a particular change without scrolling through every entry.